Three administrators share the claude.ai settings for a chain of fitness studios, and entries on one settings page sometimes differ from what a colleague remembers. The developer who built their internal change log takes screenshots to spot the differences.

If the entries are attestations on the **Security posture** page in claude.ai **Organization settings**, the Compliance API Activity Feed replaces the screenshots. Starting November 5, 2026, the feed recorded changes to those attestations as part of Security posture data, in beta for Claude Enterprise organizations. The change log can read the feed and list attestation changes from there. When only the latest results matter, the endpoint added that day, `GET /v1/compliance/organizations/{organization_id}/security_posture`, returned an organization's current Security posture results.